**A reviewer that uses both personal and team checklists**

Marcus leads a mobile team. He wants a script that reviews pull requests with the team's checklist from the repository and with his own from his home folder, using tools for reading and searching code.

The Claude Agent SDK covers this with three options. The setting sources `"user"` and `"project"` discover skills (on-demand markdown files of knowledge and workflows) from `~/.claude/skills/` and the project's `.claude/skills/`. Setting `skills` to `"all"` lets the main agent invoke every one found, and the allowed tools are `Read`, `Grep`, and `Glob`.

Python:

```python
ClaudeAgentOptions(
    setting_sources=["user", "project"],
    skills="all",
    allowed_tools=["Read", "Grep", "Glob"],
)
```

TypeScript:

```typescript
options: {
  settingSources: ["user", "project"],
  skills: "all",
  allowedTools: ["Read", "Grep", "Glob"]
}
```

Marcus passes these to `query()` with a prompt such as "Review this PR using our code review checklist".